A production editor at a small research boutique receives a folder of graphs for a first report on a newly covered stock. She needs to know whether they are ready to go into the document.

The initiating-coverage skill, in the equity-research plugin of Anthropic's anthropics/financial-services repository, has a checklist for this handoff from Task 4 (Chart Generation) to Task 5 (Report Assembly). At least 25 chart files must exist, and each must open and display correctly. They must be saved at 300 DPI, which is print quality. File names follow the convention `chart_##_description.png`. A chart index lists every file with its category, and everything is packaged in a zip file. The check matters because Task 5 embeds all the charts from that zip, so she can go down the list before asking for assembly.